`schedule.cron.timezone` is a String attribute of the `anthropic_beta_deployment` resource in the Anthropic Terraform provider. Its value is an IANA timezone identifier, for example "America/Los_Angeles" or "UTC", and it is validated against the IANA timezone database. The resource's schema lists `timezone` among the optional attributes of `schedule.cron`, but the attribute's own description marks it as required.

```terraform
cron = {
  expression = "0 9 * * 1-5"
  timezone   = "America/Los_Angeles"
}
```